A platform engineer named Tomás had to justify to his manager why a short conference slot was worth his time. His manager asked a direct question: what would he actually walk away with, beyond notes?

The description of the Code with Claude San Francisco session "From Code to Orchestration: Building with Claude in Amazon Bedrock" answered that. It promised attendees: "You'll leave with a working, team-tuned agentic dev environment on Bedrock." The session was set at 45 minutes.

The description listed the work behind that outcome. Participants would set up Claude Code in Amazon Bedrock, use CLAUDE.md to teach it the conventions their team follows, and convert routine workflows into agent skills that can be reused. Tomás could tell his manager that the stated result was a running development environment on Amazon Bedrock, tuned to a team's practices.